**Q: My script dies because `setup_anndata` isn't found in scvi-tools. What's wrong?**

The environment setup reference for scvi-tools in Anthropic's bio-research plugin (GitHub repository anthropics/knowledge-work-plugins) lists this as a known compatibility issue. It affects scvi-tools versions below 1.0, and the listed fix is to upgrade to scvi-tools 1.0 or later. The 1.x release introduced breaking changes: data setup moved from the deprecated `scvi.data.setup_anndata(adata, ...)` to a method on each model class, such as `scvi.model.SCVI.setup_anndata(adata, ...)`. This check from the same reference shows which API is installed:

```python
import scvi

if hasattr(scvi.model.SCVI, 'setup_anndata'):
    print("Using scvi-tools 1.x API")
else:
    print("WARNING: Using deprecated 0.x API - please upgrade")
```

If the warning prints, upgrade with `pip install --upgrade scvi-tools`.